On a pinned plugin, setting `served_version_id` to the version already being served will not make broken skills usable, and an upload by itself will not either. The working fix in the Claude Plugins API has two parts: store the files as a new version, then serve that version. Unpinned plugins use the re-upload steps for `registration_pending` instead. Try these only after excluding the version's scan and the installation settings as causes. The underlying problem is incomplete skill registration with claude.ai, which no API field reveals and which other kinds of failed upload can also leave behind.